# Questions about the life of a Linked billing connection

Linked billing is a beta feature of Claude Platform OAuth on the Claude API that lets a customer's Claude organization pay for usage in a developer's product. It rests on a connection between that organization and a user profile.

**What is a user profile, and who creates it?**
The developer creates it. It is a record in the developer's organization that stands for the customer.

**How does the connection begin?**
A person at the customer clicks the "Link your Claude organization" button inside the product and approves the app on Claude's approval page.

**Can any employee approve?**
No. Approval takes either the Admin or the Billing role in the customer's Claude organization. The approver can also give the app a monthly spend cap.

**What if the approver leaves the company?**
The connection stays, because it is the property of the customer's organization and not of that person.

**How does a connection normally end?**
There are three usual routes: the customer unlinks the app, an Admin in the developer's organization unlinks the customer in the Claude Console, or the developer's back end ends it through the API. Anthropic does not tell the developer about a customer's unlinking, which leaves the developer to check link status.

**Does a refused request prove the connection ended?**
An ended connection is one usual cause, but there are others. The customer may have reached the app's spend cap, their organization may have reached its monthly spend limit, or their account may hold no credit that can pay for the request.